# Starting a Zoom App with @zoom/appssdk

The Zoom plugin is a partner-built Claude plugin in the anthropics/knowledge-work-plugins repository on GitHub, made for planning, building and debugging Zoom integrations. Among its skills is zoom-apps-sdk, whose API reference, `references/apis.md`, sorts the methods of the Zoom Apps SDK (`@zoom/appssdk`) into categories that include Initialization, Context, Authorization, Meeting Action, UI, Media, Communication and Layers. Initialization comes first in the reference, and one of its methods must also come first in an app's code.

## The required first call

According to the reference, `zoomSdk.config(options)` must be called first. It initializes the SDK and declares the app's capabilities, given as a list of API names. The trailing `...` below stands for further names.

```javascript
const configResponse = await zoomSdk.config({
  capabilities: ['getMeetingContext', 'shareApp', ...],
  version: '0.16'
});
// Returns: { runningContext, clientVersion, unsupportedApis }
```

## Asking what the client offers

The second Initialization method, `getSupportedJsApis()`, checks which APIs are available in the current Zoom client. Its result holds an array of API names.

```javascript
const { supportedApis } = await zoomSdk.getSupportedJsApis();
// Returns: { supportedApis: ['getMeetingContext', 'shareApp', ...] }
```

The two results are easy to confuse: `config` returns a field named `unsupportedApis`, whereas `getSupportedJsApis()` returns one named `supportedApis`.

## Asking where the app is running

A method in the Context category, `getRunningContext()`, resolves to an object with a `context` field. Listed values include `'inMeeting'`, `'inMainClient'`, `'inWebinar'` and `'inImmersive'`, and the list is not given as complete.

```javascript
const { context } = await zoomSdk.getRunningContext();
```

Field names differ here as well. The `config` response uses `runningContext`, while this method uses `context`.